After every team call, a vice president finds follow-ups scattered over emails and notebooks. Several read like "chase the lawyers", with no name or day attached, and they are still undone a week later.

The deal-tracker skill in the investment-banking plugin of Anthropic's anthropics/financial-services repository has Claude maintain one running action item list across all deals, with six columns:

| Action | Deal | Owner | Due Date | Priority | Status |
|---|---|---|---|---|---|
| | | | | P0/P1/P2 | Open/Done/Blocked |

Priority is P0, P1 or P2, and status is Open, Done or Blocked. The skill explains the Owner and Due Date columns directly: "Action items without owners and due dates don't get done — be specific". So "chase the lawyers" enters the list tied to a deal, a named person and a date.